**Timing a user message during async tool work**

A user message that shows up while Claude is calling tools other than `wait` is awkward with async tools on the Claude API. Anthropic recommends text that prompts Claude to respond to the user, but that text is added to the answer to a `wait` call, and here no such call exists. Claude's reply then often fails to reach your application. If the message isn't urgent, keep it until Claude ends its turn or calls only `wait`.